Costs did not drop after caching was switched on for a farm-advisory service that writes a short irrigation report per field. Each call has the same agronomy instructions and ends with that field's own sensor readings. Requests succeed, so the developer has no error to investigate.

The response's `usage` object on the Claude API shows the problem. `cache_creation_input_tokens` counts tokens written to the cache at a premium, and `cache_read_input_tokens` counts tokens served from it. If writes appear on every request while reads never cover the full shared prefix, automatic caching (the top-level `cache_control` field) is wasting money on a unique tail. Its breakpoint lands after the sensor readings, which are written and never read again.

In the Python SDK, the read count is `response.usage.cache_read_input_tokens`; compare it with the size of the shared instructions. The remedy is an explicit `cache_control` marker on the last block of those instructions.